After Anthropic pauses key polling for a federation issuer because its JWKS fetches kept failing, the first step is to fix the upstream JWKS endpoint. The choice of caller then matters: if the issuer backs a rule scoped to anything besides `workspace:developer` or `workspace:inference`, OAuth callers are unable to resume polling and a Console session is needed. Polling resumes through a POST to the issuer update endpoint that carries this value:

```
jwks_polling_disabled: false
```